**Side by side: the effort parameter and task budgets on Claude Platform**

Depth per step and total work per job are separate questions, and the Claude API has a separate control for each. Both are set inside `output_config`.

| | Effort parameter | Task budget (beta) |
|---|---|---|
| Field | `effort` | `task_budget` |
| What it governs | How thoroughly Claude reasons | How much total work Claude does |
| Scope | Each step | The full agentic loop |

An agentic loop is the run of thinking, tool calls and decisions that Claude works through before it finalizes its output and waits for the next human response. Because the two controls complement each other, a single request to `claude-opus-5-6` can use `"effort": "high"` and a 64,000-token budget together.

**Signs that a task budget belongs in the design**

- The workflow involves multiple tool calls and decisions, which is where budgets work best.
- Each task has a predictable ceiling on cost or latency.
- The task is long-horizon, and the model should regulate its own token spend.
- Stopping mid-action would be harmful to the result. A supported model such as `claude-opus-5-6` watches a running countdown, prioritizes its work, and closes gracefully with a summary of findings or a progress report as the budget nears its end.

**Where task budgets are available**

The beta (header `task-budgets-2026-03-13`) runs on the Claude API, Claude Platform on AWS, Microsoft Foundry, and both the Anthropic managed and Google managed versions of Claude Models on Google Cloud. Supported models are claude-fable-5-2, claude-fable-5-1, claude-fable-5, claude-mythos-5-2, claude-mythos-5-1, claude-mythos-5, claude-mythos-preview, claude-opus-5-6, claude-opus-5-5, claude-opus-5, claude-opus-4-8, claude-opus-4-7, claude-sonnet-5-6, claude-sonnet-5-5 and claude-haiku-5-5.